**I lead a small engineering team, and most AI coding tools we've tried are fine for one-line fixes. Am I right that Kilo by Anaconda is meant for bigger jobs, like refactors?**

Yes. The Claude marketplace listing for Kilo by Anaconda says teams run it with Claude models to handle multi-step changes, refactors and pull request reviews. The same listing says that everything stays grounded in the team's own codebase, its own environments and the models it has approved. So the work it describes covers changes that span several steps and review of pull requests as well as writing code, and it is done against your repository and setup with the models your organization allows.